**Q: We're building a little timeline of our organization's Claude account, and I'd love the first entry to be "we subscribed." Is there an event for that, or only for renewals?**

There is one. The `subscription_started` activity in the Claude Compliance API records that a new subscription was created, and it covers Team or Enterprise subscriptions. Ask the activity feed for it by type:

```
GET /v1/compliance/activities?activity_types[]=subscription_started
```

The record can include `plan_type` (the type of subscription started, such as team or enterprise), `seat_count` (the number of seats purchased) and `billing_interval`, all optional and nullable. Later events have their own types: a renewal appears as `subscription_renewed`, and a plan upgrade such as Team to Enterprise appears as `subscription_upgraded`.